`custom-connector` is a skill in the Claude for Manufacturing plugin, published in the GitHub repository anthropics/claude-plugins-official. Its job is to get the plugin talking to a manufacturing system that has no vendor MCP, meaning no MCP (Model Context Protocol) server supplied by the system's maker. The skill's description lists the requests it is meant for: "connect our ERP," "we use SAP," "can you reach our MES," "set up a connector for this system," and "our system isn't supported."